Personal connectors in channels is an organization-level option that also affects Claude Tag in a Slack group DM, a direct message among several people. Where it is on, Claude can use the connectors on a member's claude.ai account for a task that member asks for, once the member allows it. Those connectors serve only the requests of the person who owns them, so other people in the group DM can't draw on them.